**I have a picture of my signature and want it on a document via the pdf-viewer plugin. How do I supply it, and do I need to know its size?**

The view-pdf skill in Anthropic's anthropics/knowledge-work-plugins repository uses the `image` annotation type for signatures, initials and logos. Its `imageUrl` property accepts a local file path or an HTTPS URL, but data: URIs are not accepted. You don't need the size, because dimensions are auto-detected when omitted:

```json
{"id": "sig-1", "type": "image", "page": 3, "imageUrl": "/path/to/signature.png", "x": 72, "y": 650}
```

You can also drag and drop an image directly onto the viewer. Either way, the result is a visual signature image, not a certified or cryptographic digital signature.